# Code review: multiagent settings on an `anthropic_beta_agent`

A pull request against a configuration for the Anthropic Terraform provider lets a Claude Managed Agents agent delegate to a second agent named `researcher`. The `anthropic_beta_agent` type calls a beta API. The proposed argument read:

```hcl
# Incorrect: the dated type name is missing
multiagent = {
  subagents = { enabled = { predefined_agents = [
    { agent = { id = anthropic_beta_agent.researcher.id } }
  ] } }
}
```

**Comment 1: the nesting is one level short.** `multiagent` expects an object with exactly one key, a dated type name. `subagents`, `workflows` and `advisor` are settings of the `multiagent_20261001` type and belong inside it. That type is what allows an agent to pass work to subagents, start workflow runs and consult an advisor model. The corrected form is:

```hcl
multiagent = {
  multiagent_20261001 = {
    subagents = { enabled = { predefined_agents = [
      { agent = { id = anthropic_beta_agent.researcher.id } }
    ] } }
  }
}
```

**Comment 2: confirm which list is intended.** `subagents.enabled.predefined_agents` holds the agents that this agent may delegate to. If the goal is for workflows to use the researcher, the list to fill is `workflows.enabled.predefined_agents`. The two settings have an identical shape, so the entry could be copied across unchanged.

**Comment 3: applying this publishes a version.** Any change to an agent creates a new version. The `version` attribute begins at 1 and goes up with each apply that alters the agent. Sessions that identify the agent by ID alone use the latest version, so those pick up the delegation list once it is published. Sessions that specify a version as well remain on the version they named, which does not include this edit if it was published earlier.